Mid-conversation system messages are system messages appended to a conversation that is already under way. Where they are available, they give a way to change Claude Fable 5.2's instructions partway through. The other option is to write the new instructions into the newest turn. Both approaches leave `system`, `tools`, and earlier messages unedited, which matters because changing those in a resumed conversation can fail the model's prefix check and return a 400 error.